**Which libraries does a traced Ruby Claude API program load?**

Tracing Claude API calls from Ruby with OpenTelemetry involves two libraries working together: one makes the requests, and the other supplies the tracer provider and span processors. An application therefore loads both of them. The requests come from the Anthropic Ruby SDK, loaded under the name `"anthropic"`. The tracing setup comes from the OpenTelemetry SDK, loaded under the path `"opentelemetry/sdk"`, written with a slash and in lowercase.

```ruby
require "anthropic"
require "opentelemetry/sdk"

OpenTelemetry::SDK.configure do |config|
  config.add_span_processor(
    OpenTelemetry::SDK::Trace::Export::SimpleSpanProcessor.new(
      OpenTelemetry::SDK::Trace::Export::ConsoleSpanExporter.new
    )
  )
end

client = Anthropic::Client.new
```